Exit statuses 4 and 69 arrived in Claude Code 2.1.325 so that a service manager can restart a Remote Control process. Status 69 means the process was unable to register. Status 4 means it stopped on its own, with one exception: a single-session run continues to exit with 0. The command that returns these statuses is `claude remote-control`.